**We're moving our Managed Agents sessions to a self-hosted environment. Who hands the built-in tool output back to the agent once we do?**

Your integration does. For Claude Managed Agents (beta) sessions with `self_hosted` environments, you are responsible for providing the results of the `agent_toolset`, and the event that carries them is `user.tool_result`.

In practice you might not write that code by hand. The SDK helpers and the CLI send these results automatically, so sending `user.tool_result` yourself matters when your integration uses neither of them.

The event applies only to `self_hosted` environments and has no role in other sessions. It is also distinct from the similarly named `user.custom_tool_result`, which is the response to a call that the agent makes to one of your custom tools.